Members of a farming cooperative receive a long harvest report every season, and the co-op's one programmer wants a small Python script that prints a readable digest in the terminal.

The Claude Files API stores the report, and a Messages API call to `claude-opus-5-6` pairs a text instruction with a `document` block pointing at the file's ID. No beta header is involved; the `anthropic` SDK must be 0.124.0 or later.

```python
import anthropic
from pathlib import Path

client = anthropic.Anthropic()
uploaded = client.files.upload(file=Path("harvest.pdf"))

response = client.messages.create(
    model="claude-opus-5-6",
    max_tokens=16000,
    messages=[{"role": "user", "content": [
        {"type": "text", "text": "Summarize the key findings in this report."},
        {"type": "document",
         "source": {"type": "file", "file_id": uploaded.id}},
    ]}],
)
for block in response.content:
    if block.type == "text":
        print(block.text)
```

The reply arrives as blocks in `response.content`, so the loop prints only those of type `text`. The report's content is billed as input tokens. The Files API is not available on Amazon Bedrock or Google Vertex AI.